When planning a Claude API integration with user profiles, ask two questions before building a flow that sends end customers to Anthropic. Does any end customer need an Anthropic program through your platform? Has link creation been enabled for your organization? A "no" to either one means you can skip the step of creating a Verification Portal enrollment link, the link an end customer opens to connect a user profile to their Anthropic organization.